**Resubmitting a plugin after a rejected request in Claude**

A member of a Claude Team or Enterprise organization whose plugin wasn't accepted for publication can read the reviewer's reason on the plugin's own page. The earlier request is closed at that point, so the way forward is to revise the plugin and send in a new request. This sequence starts when a reviewer opens the submission, selects **Deny**, and enters a reason.